Section 10.1.2, Study Discontinuation and Closure, of the FDA protocol template in Anthropic's clinical-trial-protocol skill ends its example text with a condition for resuming a study. The study may resume once concerns about safety, protocol compliance and data quality are addressed and satisfy the sponsor, the Institutional Review Board (IRB) and/or the Food and Drug Administration (FDA). The template provides this wording as a guide that authors customize as needed.